**Q: Why does the S&P Global earnings preview skill keep writing files to `/tmp` after every call?**

A: That comes from its Intermediate File Rule, which protects collected data from context window compression. The `earnings-preview-single` skill, in the S&P Global plugin of Anthropic's `anthropics/financial-services` repository, instructs Claude to create a working directory at the start of Phase 1:

```
mkdir -p /tmp/earnings-preview
```

From then on, the raw data from each MCP tool call must go into a file in `/tmp/earnings-preview/` immediately after the call returns, before the next call is made. The skill says not to hold data only in memory. Examples of these files are `company-info.txt` from Phase 1 and `transcript-extracts.txt` from Phase 2.